**My error handler treats 403 as "we lack access" and everything else as a bug in our request. That covers all access problems on the Claude API, right?**

No, that handler would misclassify two cases. When your organization cannot use a model, the Claude API normally responds with 404 `not_found_error`, not 403. When you send an `anthropic-beta` header value that your organization is not enabled for, the response is 400 `invalid_request_error`, with this message:

```
Unexpected value(s) `<value>` for the `anthropic-beta` header.
```

A beta value that doesn't exist at all returns the same text. So a 404 on a model or a 400 on a beta header can be an access issue even when your request is well formed.